**When diners are tired of waiting**

A restaurant-ordering kiosk answers menu questions with Claude Opus 5.6. Customers in line tap the screen impatiently, and the chain's owner thinks the bill is high for such short exchanges.

Claude Sonnet 5.6 addresses both complaints. It costs $2 for input and $10 for output per million tokens, half of the $4 / $20 charged for Claude Opus 5.6. Its comparative latency is rated Fast, where Opus 5.6 is rated Moderate.

Several listed specifications stay the same across the switch. Both models have a 1M-token context window, 128K max output, adaptive thinking that is always on, a default effort of `medium` on the Claude API, and a reliable knowledge cutoff of October 2026. The latency ratings are relative to the current lineup, so the developer should time real kiosk questions on Claude Sonnet 5.6; prompt length, output length and thinking effort all affect the result.